**Q: I run a 40-person company on Claude's Team plan. Is there any way to control which add-ons people install in the Claude Desktop app, and who gets to set that up?**

Yes. The feature you want is the desktop extension allowlist, which lets an organization manage its members' access to desktop extensions in Claude Desktop. An allowlist is a set of approved extensions, and your team can use the ones you put on it. The feature is offered on Team and Enterprise plans, and it is available to people with the Owner or Primary Owner role. If you hold either role on your Team plan, you can configure it yourself. Otherwise, ask an Owner or the Primary Owner of your organization to do it.